**Q: TypeScript Agent SDK throws "Native CLI binary for ... not found". Our installs omit optional deps. Fix?**

The omitted optional dependencies are the cause. The TypeScript Agent SDK delivers its native Claude Code binary as an optional dependency, so a package manager that skips those leaves the SDK with no binary, and it throws `Native CLI binary for <platform>-<arch> not found`.

Install Claude Code separately and set the `pathToClaudeCodeExecutable` option to that `claude` binary:

```typescript
import { query } from "@anthropic-ai/claude-agent-sdk";

for await (const message of query({
  prompt: "Hello",
  options: { pathToClaudeCodeExecutable: "/path/to/claude" },
})) {
  console.log(message);
}
```

Replace `/path/to/claude` with the real location on your machine. The same message also appears in executables compiled with `bun build --compile`, for a different reason: `require.resolve` doesn't work inside their virtual filesystem.